A new conversation with Claude in a Slack channel that currently has no guests receives the scope's complete access, identical to what the **Full access** value gives, even when the channel is set up to limit Claude around guests. The start of each conversation is the point at which Claude works out its access. That describes the **Channel only** value of Claude Tag's **How should Claude work in channels with guests** setting, which operates where the **New** Claude Tag version answers.